**My admin handed me a personal Claude API key scoped to the organization. What else does my PHP code have to send with it?**

Send the workspace ID. When the Anthropic PHP SDK authenticates with a personal key or a service account key that is scoped to the organization, the request needs the `anthropic-workspace-id` header, with the ID of the workspace as its value. The SDK has a per-request option for selecting the workspace, so the choice can be made call by call. This requirement is tied to organization-scoped personal and service account keys. API keys are also not the only way to authenticate: Workload Identity Federation is available as another authentication option.